When a member of a Claude Enterprise organization belongs to several groups, it can be unclear which custom role gives them access to a given connector and at what level. To find out, open the "⋮" menu on their row in Organization settings > Members, select "View effective role" (shown for "Custom" members who have a custom role through a group), and look at the Connectors tab. It pairs every connector's resulting permission level with the role behind it. You can only inspect access there; to adjust it, edit the roles assigned to the member's groups.